Restricting a tool on a connector, with no other edit, leaves the connector's modification time as it was. Changes to the name, the URL or other settings are what the timestamp tracks, and the beta Claude Connectors API for Claude Enterprise organizations exposes it as `updated_at`. The member (`user_actor`) or Admin API key (`api_actor`) behind the latest settings change appears in `updated_by`. A null there means that nobody has changed the connector's own settings yet, or that Anthropic made the most recent change.